The user's message is the second call, not the first, in a basic TypeScript client that streams a Claude Managed Agents session and answers custom tool calls. By the time `user.message` goes out, the stream should already be open, so `client.beta.sessions.events.stream` precedes `client.beta.sessions.events.send`. This is the stream-first order. The reference custom tool loop, which reads history at start-up, expects the message to be sent earlier instead.

```typescript
const stream = await client.beta.sessions.events.stream(session.id); // 1. open
await client.beta.sessions.events.send(session.id, {                 // 2. send
  events: [{ type: "user.message", content: [{ type: "text", text: "Run the test suite." }] }],
});
for await (const event of stream) {
  // 3. handle events
}
```